**Troubleshooting: a Claude Platform on AWS bill looks higher than expected**

*Symptom:* the charge for Claude Platform on AWS exceeds your estimate, or a negotiated discount seems to be missing.

**The unit price still reads $0.01.** This is normal. The platform bills in Claude Consumption Units (CCUs), and the CCU price never moves from $0.01 USD. A discount is applied when token usage is converted to CCUs, so look for it in the quantity metered.

**Traffic began before the private offer was accepted.** Discounts do not reach back to usage incurred before acceptance. At sign-up on the Claude Platform on AWS service page, the AWS Console searches for a private offer associated with your account and asks you to accept it in AWS Marketplace. Questions about the terms go to your Anthropic account representative.

**You expected an Amazon Bedrock offer to cover the usage.** Holders of an existing Bedrock private offer should reach their Anthropic or AWS account representative before starting on Claude Platform on AWS, to make sure that discounts are applied correctly.

**Requests pin inference to the US.** With Claude 4.6 and later models, `inference_geo: "us"` multiplies pricing by 1.1. An estimate made at standard rates matches only the default value, `inference_geo: "global"`.

**The bill gives too little detail to investigate.** The AWS bill carries a single CCU line item, and AWS Cost Explorer shows CCU in aggregate. The real-time breakdown is in the Claude Console, which you reach through the AWS Console.